An hour of prompt caching for a lengthy system prompt takes three nested pieces in the Claude Java SDK. The outer call is `.systemOfTextBlockParams(...)`, which receives a list. Inside it, a `TextBlockParam` holds the prompt text. On that block, a `CacheControlEphemeral` states the time to live (TTL) through the optional `.ttl(...)`, whose choices are `TTL_5M` and, for this case, `TTL_1H`.

```java
CacheControlEphemeral oneHour = CacheControlEphemeral.builder()
    .ttl(CacheControlEphemeral.Ttl.TTL_1H)
    .build();

// on MessageCreateParams.builder()
.systemOfTextBlockParams(List.of(
    TextBlockParam.builder().text(longSystemPrompt).cacheControl(oneHour).build()))
```